You exchange the authorization code, store the connection, bill the customer three seconds later, and the Claude API refuses. With Linked billing (beta), a new connection can need roughly 10 seconds after the code exchange before it works. Resend that first request once the 10 seconds have elapsed. This advice covers a refusal with the code `user_profile_billing_not_authorized` inside that window; if the same code comes back on the later attempt, move on to fixing the underlying cause.